**Comparison: the starting state depends on how the credential was created**

An `environment_variable` credential in a Claude Managed Agents (beta) vault places an opaque placeholder in the sandbox and substitutes the real secret into outbound requests. Its `injection_location` object has two booleans, `header` and `body`, that enable substitution in each part of a request. Three creation routes give these results:

| Route | `header` | `body` |
| --- | --- | --- |
| API request without `injection_location` | enabled | enabled |
| API request with `{"header": true}` | enabled | disabled |
| Claude Console, body injection not enabled in the form | enabled | disabled |

The first row requires leaving the object out altogether. Writing `null` for the object, for `header` or for `body` is refused with a 400 ("omit the field instead").

In the second row, `body` is off because any field missing from a supplied object defaults to `false` on create. This is the narrower setup: most services look for an API key in a header, while payloads are frequently built from material the agent is handling and expose more.

The third row causes trouble for clients that post the secret in the body, for example in a form-encoded token request. The service receives the literal placeholder and answers with its own authentication error. Turn on body injection in the Console form when creating the credential, or update the credential afterwards with:

```json
{"injection_location": {"body": true}}
```

Updates follow a different rule from creation, because each field merges on its own. The payload above adds body substitution while `header` stays enabled, and sending `{"body": false}` later removes it again with `header` untouched. One limit covers both operations: a request that would leave `header` and `body` both disabled returns a 400.